**Briefing: where credentials and decrypted traffic stay in Anthropic Sandbox Runtime**

Anthropic Sandbox Runtime (srt), a beta research preview, places a filtering proxy between a sandboxed process and the network. Two of its mechanisms handle secrets: the proxy credential given to Java tools, and the traffic decrypted under `network.tlsTerminate`.

**The Java proxy credential.** On macOS and Linux, srt adds a small `-javaagent` to `JAVA_TOOL_OPTIONS`. Nothing but the jar path goes into that variable, and the credential stays in `HTTPS_PROXY`. At startup the agent derives `http[s].proxyHost`/`Port` and `http.nonProxyHosts` from the proxy environment variables, turns Basic auth back on for CONNECT tunnels, and installs an Authenticator for the proxy endpoint.

**Which tunnels are decrypted.** A client opens a tunnel with a CONNECT request. With `network.tlsTerminate`, srt replies `200` when the host is allowed and absent from `excludeDomains`, then reads the client's first bytes. A TLS ClientHello leads to termination in the SRT process, on the socket the tunnel already uses. Anything else passes through as an opaque tunnel, unless `refuseOpaqueTunnels` is set, in which case it is refused.

**Where the plaintext goes.** The decrypted connection is given to an HTTP server that never listens. Every request on it goes through `filterRequest` and the credential hooks, and is then forwarded over a second TLS connection whose upstream certificate is verified. Decrypted traffic, including credentials injected into it, exits the SRT process only re-encrypted and only to that verified upstream. No per-tunnel listener or per-tunnel socket file exists, so another process has nothing to connect to.

**Certificates and keys.** The leaf certificates that srt mints to terminate TLS share one key per certificate authority (CA). The proxy retains the certificates for the 256 host names used most recently.